Priya runs the LLM gateway that her company's engineers use to reach Claude. On Monday, three of them forward screenshots from Claude Code. Two show `this session isn't eligible`, and the third shows `Auto mode can't check actions in this session`.

Messages like these point to auto mode's server-side checks, the classifier review that Claude Code requests from the server in auto mode sessions. That review adds an `anthropic-beta` value and a `safeguards` field to the request, and the response carries `safeguard_results`. As the gateway operator, Priya should find out whether the checks reach the affected sessions. She tests one session with `claude --permission-mode auto` on Claude Code v2.1.345 or later and reads the **Auto mode server** row in `/status`, first before any prompt and again after Claude replies to a request to run a shell command.